# Troubleshooting: an Artifact is missing from List Code Artifacts

**Symptom:** You expect an Artifact in the results of `GET /v1/compliance/apps/code/artifacts`, the Claude Compliance API call that lists Artifacts under a parent organization, and it is not there.

**Check 1: Does the request filter on `updated_at`?**
The operators `gt`, `gte`, `lt` and `lte` take RFC 3339 timestamps. When several are sent, they are AND-ed and the tightest bound applies, so the range may be narrower than you intended. Two further effects can hide an item. The filters run against an eventually-consistent index, which may not yet reflect a recent publish. Artifacts published before the field was recorded have `updated_at: null` and can never match. *Fix:* remove the time filter, which is the approach to use whenever the enumeration must be compliance-complete.

**Check 2: Was the Artifact published while the export was running?**
Results are ordered by Artifact identifier. A newly published item is not guaranteed to come last and may land before the pagination cursor, where the current run does not revisit. *Fix:* wait until publishing quiesces and enumerate again from the first page.

**Check 3: Does the Artifact still exist?**
Permanent deletion and removal by data retention both take an Artifact out of the results. *Fix:* this endpoint offers none, because it does not return such Artifacts.

**Check 4: Does its organization still exist?**
If the child organization that owned the Artifact has since been deleted, the Artifact is left out in the same way.

When an unfiltered listing that ran to its last page during a quiet period still lacks the item, look at checks 3 and 4.